The `/design-handoff` skill in the Design plugin for Claude Cowork is a generic starting point that a team can customize. Once Cowork has produced a prototype build you would actually put in front of a participant, send this prompt:

```
Make what we've done in this task so far into a skill, or edit the /design-handoff skill with my feedback.
```

Your version can include your component naming, data fixtures, interaction conventions and the wrapper page your prototypes always sit in. From then on, the skill runs with those standards.